**Save-time and turn-time failures from fast mode**

Fast mode can break a self-hosted Claude Managed Agents setup at two different moments. An error on saving, `fast speed not supported for model`, means the server doesn't accept fast mode for that model. Failing turns after a clean save can mean the inference provider doesn't serve the model in fast mode. Unless both server and provider support it, leave out the agent field that requests it, which is `speed` with the value `"fast"` (`Speed` in the C# and Go SDKs).